# Lab exercise: see how effort changes a Claude agent's thinking

**Goal.** Measure how many tokens a Claude API tool-using agent spends on adaptive thinking, then change that amount and confirm the change with numbers.

**Why the printed text is not enough.** With `thinking={"type": "adaptive", "display": "summarized"}`, thinking blocks carry summaries. They are readable, but they do not tell you the cost of the thinking. The counts live in each response's `usage`, and one turn (a user question through to its answer) can span several requests.

**Step 1: write a tally.** Collect the turn's responses from `client.messages.create` in a list and pass them to this Python SDK helper:

```python
def report_turn(responses) -> None:
    output = thinking = 0
    for response in responses:
        output += response.usage.output_tokens
        if details := response.usage.output_tokens_details:
            thinking += details.thinking_tokens
    print(f"Turn: {output} output tokens, {thinking} for thinking")
```

The `if` confirms that `output_tokens_details` is there before `thinking_tokens` is read.

**Step 2: record a baseline.** Ask two questions in one conversation. For reference, a single run of Anthropic's inventory agent on Claude Opus 5.5 printed:

```text
Turn: 595 output tokens, 99 for thinking
Turn: 733 output tokens, 148 for thinking
```

**Step 3: change effort.** Effort is the control for how much Claude thinks. Adjust it, ask the same questions, and set the new counts beside the baseline.

**Check your understanding.**

- *How many output tokens did the first reference turn produce: 595 or 694?* It produced 595. The 99 thinking tokens are inside that total, which leaves 496 for everything else.
- *Is that thinking finished with after the turn?* No. It returns as input on later requests.